On Amazon Bedrock, mid-conversation system messages (`role: "system"` entries within `messages`) are available through the Messages API for Claude Fable 5.1, Claude Mythos 5.1, Claude Fable 5, Claude Mythos 5, Claude Opus 5.5, Claude Opus 5, Claude Opus 4.8, Claude Sonnet 5.5, and Claude Haiku 5.5. The Claude API supports four more models: Claude Fable 5.2, Claude Mythos 5.2, Claude Opus 5.6, and Claude Sonnet 5.6. Amazon Bedrock (`bedrock-runtime`) is listed separately and has its own set of supported models.